**Client span totals come up short on compacted requests**

*Newbie question. I read tokens from the SDK's `anthropic.messages.create` spans. When the Claude API compacts the context, is `gen_ai.usage` all I need?*

You need two more attributes. If you count a request from the Anthropic SDK's OpenTelemetry span `anthropic.messages.create` with the kind `CLIENT`, and the API compacted that request's context, add the compaction tokens from the same span:

```text
input  = gen_ai.usage.input_tokens  + anthropic.usage.compaction.input_tokens
output = gen_ai.usage.output_tokens + anthropic.usage.compaction.output_tokens
```

Use the client span this way only for requests that have no API spans. When the API did emit spans for a request, sum the `gen_ai.usage` input and output tokens on `anthropic.model_request`, `anthropic.compaction` and `anthropic.session.outcome_evaluation` instead.